Each spring, an operations lead at a charity federation recruits volunteers and pays outside advisers to vet the finances of the groups it funds, because the staff cannot get through them all. He would like to know whether a peer has brought that work back inside. Sabra Williams, IT Manager at the United Way of Greater Philadelphia and Southern New Jersey, described such a shift in the Patrick J. McGovern Foundation's Claude Enterprise case study. Her organization had relied on volunteers and consultants because the internal team couldn't manage the portfolio's entire due diligence workload alone. With Grant Guardian, the foundation's tool built on Claude, Williams said the team handled the work quickly itself, saved significant time and money compared with the earlier manual process, and freed up time across the entire staff.